code-reviewer, security-reviewer and api-documenter are three subagents that the claude-automation-recommender skill can recommend after analyzing a codebase. Subagents in Claude Code are specialized reviewers or analyzers that run in parallel. code-reviewer does parallel code review and is recommended for large codebases of more than 500 files. security-reviewer performs security audits and is recommended where there is auth or payments code. api-documenter handles OpenAPI generation and is recommended for API projects. The skill belongs to the claude-code-setup plugin in anthropics/claude-plugins-official.